**Q: I'm coding the cron job that watches our platform's zero data retention customers. Which conditions should trigger a shutdown?**

For a marked customer on zero data retention (ZDR), read `programs.efs.status`, the status field that ZDR shares with Enterprise Frontier Safeguards (EFS). Three results mean you stop ZDR:

1. The status is `rejected`.
2. The status is `pending` after it was `active`, so your job needs to remember the earlier value.
3. The status is `active`, but the `data_retention_exemption` feature stays `inactive` for more than a few minutes.

Stopping ZDR means moving that customer's requests for models under your ZDR terms to 30-day retention. Add a manual path as well: the status doesn't show every refusal, so you also stop when Anthropic tells you to.